**Bio-research plugin, `start` skill: what falls under "Literature & Data Sources"?**

Four entries. When the `start` skill of Anthropic's bio-research plugin has Claude check the connected MCP servers (its integrations with data sources and tools), this group holds the following, each written with a `~~` placeholder for the tool:

- `~~literature database` for biomedical literature search
- `~~literature database` again, this time for preprint access in biology and medicine
- `~~journal access` for academic publications
- `~~data repository` for collaborative research data (Sage Bionetworks)

The same placeholder appears twice, once for literature search and once for preprints. This is the first of three groups, the others being "Drug Discovery & Clinical" and "Visualization & AI".